Configuration is saved one time and runs are started many times: that difference in frequency gives Claude Managed Agents (beta) its two core objects. A support tool that handles a hundred tickets, one run per ticket, makes a single `POST /v1/agents` call and a hundred `POST /v1/sessions` calls. What the single call produces is the Agent, a persisted config whose ID is stored and reused. What each repeated call produces is a Session, which always points at a pre-created agent.